**Q: Does unified Claude have outbound network access out of the box? Our analysts may need to install packages.**

Not by default. Network egress, meaning outbound network access, is off by default for Enterprise in the unified Claude experience, which merges Chat and Cowork. Admins of a Claude Enterprise organization choose among four settings:

- off
- package managers only
- a custom list of domains
- all domains

For analysts who just need to install packages, package managers only is the narrowest option that fits. A custom list suits cases where specific domains must be reachable. Egress is also one of the settings to check before piloting the unified experience.